Every forecast meeting, a regional sales manager notices the same gap: calls are recorded, yet the deals themselves show old stages and stale close dates. Reps treat the deal record as a second chore and postpone it.

The two jobs can be done together in Claude in Chrome, which is available to all paid plan users. While Claude logs call activities in Salesforce, a rep can ask it to update the opportunity records with what the call revealed, such as the stage, the close date or the competitors field. For example:

```
For Acme Corp, move the opportunity to "Demo Scheduled" and update the close date to end of Q1. Add Competitor X to the competitors field.
```

The rep must be logged into Salesforce in Chrome, because Claude works through the existing browser session.